Two teams at an insurance firm compare OpenTelemetry traces of their Claude Managed Agents sessions. In one, the agent's first round of work hangs under the request that created the session. In the other, it hangs under a later request. A dashboard owner suspects a bug.

Both trees are correct. The Claude API parents each turn under the request that started it. The first team passes `initial_events` to `sessions.create`, which starts the session and its first turn together, so the first `anthropic.session.turn` span sits under `anthropic.sessions.create`. The second team omits `initial_events`, so that span sits under the first `sessions.events.send` instead.

Turn spans are emitted by the API, are available on the Claude API only, and arrive through a destination, the backend endpoint registered in the Console. This tracing is in beta, so span names can change between versions.